A landscaper has six clients who haven't paid. One has been reliable for years, and another pays late almost every time. Sending both the same reminder feels wrong, but she doesn't want to work out the right wording case by case.

The invoice-chase skill in Anthropic's Small Business plugin, kept in the anthropics/knowledge-work-plugins repository, fits the tone of each overdue-invoice reminder to how that customer has paid in the past. The rules sit in its reference file `tone-matching.md`, which holds the scoring logic and the email tone guidelines. Each customer is scored from payment history, and the score selects a Gentle, Neutral or Firm email. Her dependable client could therefore get a friendly note while the habitual late payer gets a direct one. Like every skill in the plugin, it pauses before acting, so nothing sends without her say-so.